The developer of a pet-sitting marketplace wants to watch a brand-new user create an account while adding its connector in Claude. In her everyday browser she is already logged in, so her server jumps straight to the permission screen and she never sees account creation.

Checking connector sign-up with Claude (signing in with Claude is in beta) starts with deploying the changes to a test server and preparing two things:

- A browser that isn't logged in to the product.
- A Claude account whose email address has no account on the test server and is on the test app's **Test users** list.

The account has to meet both conditions. An address that already has an account on the test server would be found during the account lookup, so it wouldn't exercise the new-account path. With both ready, she adds the test server to Claude as a custom connector under that Claude account.